Priya manages inventory for a bicycle shop. Her Google spreadsheet has supplier orders on one tab and sales on another, with messy product names, and she wants them matched up and charted.

The Claude for Google Workspace add-on, which Anthropic put into public beta on October 6, 2026, covers both parts in Google Sheets. Claude can write formulas, build pivot tables and native Sheets charts, and add new tabs. For joins or data cleaning, it can pull a range into Python and write the results back into the sheet. Priya can ask in the sidebar for the product names to be cleaned and the two tabs joined, which is the kind of work that can go through Python. She can then ask for a pivot table on a new tab and a chart of the result.